**Briefing: the Get Plugin Usage endpoint of the Claude API**

Anthropic's Claude API includes a beta group of organization analytics endpoints, and one of them reports on plugins. Its name is Get Plugin Usage. It is documented on the Plugins page of the API reference, at `https://platform.claude.com/docs/en/api/beta/organization/analytics/plugins`.

The call uses the HTTP method GET and this path:

```
GET /v1/organizations/analytics/plugins
```

Anthropic describes the operation in a single sentence: "Get per-plugin install + invocation usage for a given day, with pagination." That sentence settles four things about what a caller receives.

- **Breakdown.** Usage is reported per plugin, so each plugin's figures are given separately.
- **Measures.** Two kinds of usage are covered. One is installs, and the other is invocations, meaning the occasions on which a plugin is called into use.
- **Period.** The data is for a given day.
- **Delivery.** Results are paginated, which means that a result set can be divided into pages that the caller retrieves in turn.

The path itself shows where the endpoint sits. After the `/v1` prefix come `organizations`, then `analytics`, and finally `plugins`, which matches its place under beta organization analytics in the reference.